**Q: A coworker told me the Sentry Autofix quickstart has the agent fix production bugs on its own, with nobody looking at the change. Is that how it works?**

Your coworker has it wrong: a person reviews every fix. Managed Agents: Sentry Autofix, in Anthropic's claude-quickstarts repository, fixes a production error by pull request, using Claude Managed Agents and the Sentry MCP server. Each Sentry issue gets a webhook-driven session. The agent reads the stack trace and Seer's root cause analysis, reproduces the bug with a failing test in a mounted GitHub repository, and pushes a branch. The host then opens the pull request through a custom tool, which puts the fix in front of a human reviewer.